`{id, speed?, effort?, inference_geo?}` is the object form of the `model` field on a Claude Managed Agents agent. `id` holds the Claude model ID, and the three optional keys control fast mode (on a model that has it), the effort level and the geography that serves model requests:

```json
{"id": "claude-opus-5-6", "effort": "high"}
```

`effort` accepts `low`, `medium`, `high`, `xhigh` or `max`. `inference_geo` accepts `"us"` or `"global"` and returns a 400 on a model without geographic inference pinning. An agent that needs none of the three can set `model` to a bare string such as `"claude-opus-5-6"`.